**Honestly a bit lost here. Claude got deep into a long market analysis and stopped with a refusal. How do I get a different model to carry the same turn forward?**

If the request enabled Resumable Messages (beta on the Claude API, header `resumption-2026-10-08`), another model might be able to take over. That's possible when `stop_details.resumption.type` is `available_on_other_model`.

On the retry that carries the token, make `messages` end in all the complete blocks of the turn, including the ones from the refused response. The reply then opens with a `fallback` block. Append its `content` to that same `assistant` message instead of creating a new one.

Expect some repetition: the other model sees refused text only if a tool result comes after it, and it starts any other text again after the `fallback` block. Remove the earlier copy from your display, but keep it in `messages`.